**Microsoft 365 and Google Docs: is Compliance API session support equal for both?**

*Half our company uses one suite and half uses the other, so I'd love to treat them identically.*

They sit at different maturity levels. The Compliance API's local and remote session endpoints, which return transcripts of sessions on users' machines or in Claude add-ins and of sessions in the cloud, are stable for exactly three products: Cowork, Claude Code, and Claude for Microsoft 365.

The Claude add-ins for Google Docs, Google Sheets, and Google Slides are covered in beta. Also in beta are sessions in Claude Tag, Claude in Chrome, Claude Science, and the new projects experience. Your Microsoft 365 half has stable coverage, and your Google half has beta coverage.